**Reading `thread_already_continued`**

`thread_already_continued` comes back with status 400 when a continue request names a `previous_message_id` that has been continued before. In message threads, the Claude Messages API beta behind the header `message-threads-2026-08-12`, a thread is append-only and each response `id` can be continued once. Point the request at the newest response:

```json
"thread": {"type": "continue", "previous_message_id": "<latest response id>"}
```

A client that never received the newer response has no `id` to use, so it replays the full conversation in a new request with `"thread": {"type": "create"}`.